Output as long as 300k tokens is available on the Message Batches API, in beta, for nine Claude models. Five are Opus models (Claude Opus 4.6, 4.7, 4.8, 5 and 5.5), three are Sonnet models (Claude Sonnet 4.6, 5 and 5.5), and one is Claude Haiku 5.5. The nine do not include Claude Opus 5.6. To get the higher limit on a supported model, a request carries the beta header `output-300k-2026-03-24`.